**What's Scriptivox? I saw it in the Claude marketplace and couldn't tell if it's a note-taking app or something else.**

Scriptivox is a transcription plugin listed in the Claude marketplace. It takes recordings of meetings, interviews, podcasts and videos and turns them into text with speaker labels, so the transcript shows who said each line. Its listing describes a second step as well: the transcript can then be turned into minutes, show notes or subtitles. That makes it a tool for converting recorded speech into text and then into a finished document.